The canvas-design skill in Anthropic's anthropics/skills repository illustrates the idea of a design philosophy, an aesthetic movement that Claude writes and then expresses as art, with five examples. Their names are "Concrete Poetry", "Chromatic Language", "Analog Meditation", "Organic Systems" and "Geometric Silence". The skill cautions that these examples are condensed and that an actual philosophy should be 4-6 substantial paragraphs.